Browsing her team's traces, a platform administrator named Ingrid spots the full description of their inventory-lookup tool. She is puzzled, because nobody turned on the recording of prompts, and she assumed only numbers left the process.

What she sees is the expected behavior of `metadata_only`, the default content mode of the Anthropic Python SDK's OpenTelemetry tracing (beta). In this mode the spans, which are the timed records of requests and tool runs, omit prompts and responses. They carry identifiers, timing and token counts, and they still export several pieces of text:

- tool names and descriptions
- agent names
- MCP (Model Context Protocol) server names
- the `conversation_id`, if the code sets one

Whatever her developers write in those fields reaches the observability backend, and the `conversation_id` should hold no user data. Ingrid can confirm the active mode by inspecting `client.open_telemetry`, which shows `'content_mode': 'metadata_only'`.